**Clipped headlines and default fonts**

Henrik presents facilities contracts to school boards. His past decks embarrassed him on the projector: headlines ran off the edge, a chart sat on top of a caption, and everything was set in the default font.

When Claude builds a presentation deck, the prompt can carry design direction that addresses these problems up front. Henrik can state the tone that suits his audience, ask for premium typography, request brand colors, and tell Claude to size text conservatively and check for overlaps:

```
Design direction: approachable but appropriate for school board members. Use premium typography (not default fonts) and our brand colors from the logo I'm uploading. Make sure text is conservatively sized so nothing gets cut off, and verify that no elements overlap.
```

He uploads the logo with the message. The deck that comes back is a draft, and he adjusts it through follow-up prompts.